After being drilled on a case, a law student sees each question sorted by how it went. Those answered confidently and correctly are listed as Strong, those where the student guessed or hedged as Shaky, and those the student didn't know as Missed. The markdown report also counts the questions drilled and opens with `# Cold-Call Prep — [case] — [date]`. It is the post-drill summary, Step 4 of `cold-call-prep` in Anthropic's claude-for-legal Law Student plugin.